The business-pulse skill in Anthropic's Small Business plugin treats a group of its report sections as conditional. Commerce (Shopify), Fulfillment (Square), Payroll (Gusto), Ads (TikTok Ads), Card spend (Ramp / Expensify), Signatures (DocuSign), internal signals from RingEx Chat and Customer Support (Zoho Desk) all follow one rule: each is included only if its connector is available. When the connector is not available, the skill has Claude omit that section entirely.